**A grader passed even though the agent did nothing**

*Weird one. My Claude agent produced no output file on a case, yet the grader that gates our eval marked it a pass. Where do I look?*

Start with what the grader reads: confirm that it opens the artifact the agent actually writes. Next, look for anything outside the fixture, the case's controlled setup, that could flip the verdict. Pre-seeded files are one candidate, and host repo state and the wall clock are two more examples. A grader that escapes its fixture measures the environment instead of the agent, and one that reads the wrong artifact isn't measuring the agent either. Spot-check the graders your gates depend on in this way before round 1 of a hill-climb.